The Helena by Enrich Labs connector, which links Claude to an autonomous AI marketing agent named Helena, lists one tool in the Claude marketplace: `send_turn`. Every reply from Helena returns the final answer, relevant links, the actions and tools used, and a `sessionId`. The `sessionId` is the value provided to continue the conversation.